Notra is a plugin listed in the Claude Marketplace on claude.com. Its listing carries the tagline "Track AI search visibility", which sums up the plugin's focus on how a brand shows up in AI search. The page includes an "Add to Claude" link, so users can add Notra to Claude from the listing itself.